A Claude artifact link may keep working even when an organization's artifact flags read false. An admin can allow a public link for one artifact while members in general cannot share by public link, the state shown by `artifact_external_sharing_enabled` ("External sharing") being false. Likewise, some existing artifacts and links still function after members lose the ability to create, edit and share artifacts, which is reported by `artifact_publishing_enabled` ("Artifacts"). The Compliance API returns both flags from `GET /v1/compliance/organizations/{organization_id}/settings`.